`call_log` and `call_path` are legacy array fields in Zoom Phone. The Zoom Phone deprecation notes in the partner-built Zoom plugin for Claude list each one separately under legacy array fields and give both the same deprecation date, November 2026. That date comes later than the full deprecation dates that the notes give for the legacy Call Logs API (v1), April 2026, and the legacy Call Log webhooks (v1), May 2026.